**If Claude only needs to read the text of a Word file, what does the docx skill have it do? And can it still see tracked changes that way?**

The docx skill, which Anthropic shows as an example in its guide "How to create Skills" (November 19, 2025), tells Claude to convert the .docx file to markdown using pandoc when it just needs the text. The skill notes that pandoc preserves document structure and can show tracked changes. This is the command it gives:

```bash
pandoc --track-changes=all path-to-file.docx -o output.md
```

The `--track-changes` option accepts `accept`, `reject` or `all`, and the skill's example uses `all` to convert the document to markdown with tracked changes.